**Q: I've written plenty of Claude Code hooks, and this Stop hook is looping on purpose. It sometimes needs more than eight rounds before it's satisfied, and Claude Code cuts it off. Is that limit fixed?**

No, you can raise it. The cutoff is the Stop hook block cap: Claude Code overrides a Stop hook that blocks eight times in a row with no tool call from Claude in between. For a hook that legitimately needs more than eight iterations to converge, increase the cap with `CLAUDE_CODE_STOP_HOOK_BLOCK_CAP`. If the repeated blocking turns out to be accidental, the better fix is in the script itself: parse `stop_hook_active` from the JSON input and exit 0 when it is `true`.